`browserFallback`, the Claude Desktop on 3P setting (version 19.28495.1 or later) that lets a brokered Microsoft Entra sign-in move to the browser, does not cover every unfinished sign-in. The browser stays closed when the user cancels the brokered sign-in, lets it time out, or is offline. The setting applies to sign-ins that use `inferenceGatewayOidc` (LLM gateway) or `inferenceIdpOidc` (Amazon Bedrock). Microsoft Foundry sign-in and Workforce Identity sign-in for Google Cloud's Agent Platform have no fallback.